**Backing out of a wrong turn in Claude Code**

When Claude Code has gone in the wrong direction, writing more prompts to undo the detour isn't the only way out. The session already holds points to revert to, called checkpoints, because every user prompt creates a new one. Pressing Escape twice in quick succession on an empty prompt brings up the menu for going back. The feature is called rewind, and it is the tool for course-correcting when Claude drifts.